**Parsing `report_json` defensively**

`report_json` holds the report agent's reply in the Claude Cookbook vulnerability detection agent (Python Claude Agent SDK, April 22, 2026). Although the prompt forbids code fences, the notebook does not assume clean output. It strips whitespace, removes a fence if the text begins with one, and wraps `json.loads` in a `try`/`except json.JSONDecodeError` that prints the raw output when parsing fails.

````python
raw = report_json.strip()
if raw.startswith("```"):
    raw = raw.split("\n", 1)[1].rsplit("```", 1)[0]
try:
    report = json.loads(raw)
except json.JSONDecodeError as e:
    print(f"[report agent did not return clean JSON: {e}]\n")
    print(raw)
else:
    print(json.dumps(report, indent=2))
````